An automation engineer is planning two new tools for a plant, one that produces a record and one that reads it. His instinct is to build both and then write down whatever format they ended up sharing. He looks at how the Claude for Manufacturing plugin, in anthropics/claude-plugins-official, handled the same order of work.

That plugin did it the other way round. Its handoff contracts are files in `shared/contracts/` defining the data one skill emits and another consumes. The contracts README says that all twelve skills of the plugin are now built and that both sides of every listed contract exist, yet each contract was still written first, on purpose. Its reasoning is that "defining a handoff after both sides are built means one of them is wrong." Following that order, he would write the format before either tool.